**Searching and fetching are read-only, so can't I leave both web tools on `always_allow`?**

Both tools send something out, so neither is purely read-only. In Claude Managed Agents (beta), a URL that the agent opens with `web_fetch` can carry data to the site it points to, which is why `auto` is the recommended policy there: the server evaluates each call. For `web_search`, the answer depends on the data. If the agent handles anything you would not want sent in a search query, set `always_ask` so each call waits for your approval. If it doesn't, `always_allow` is fine. An `allowed_domains` list won't settle this for you, because on `web_search` it limits which sites results come from and has no effect on what the query contains.